**Q: A user of my Claude research tool starts a different conversation, with the same tools, instructions and documents. Does caching begin from zero?**

No. With four `cache_control` breakpoints in a Messages API request (last tool definition, system instructions, RAG documents, final user message), reuse depends on what changed:

| Change | Segments reused |
|---|---|
| New turn appended, earlier content untouched | All four |
| Conversation changed, same tools, instructions and documents | First three |
| RAG documents updated, same tools and instructions | First two |

Your case is the middle row: tools, instructions and documents are read from the cache, provided they are still within the cache lifetime. On models with preserved thinking, a request that edits earlier content can get a 400 error when it sends thinking blocks back, so mid-conversation changes belong in a new message.